Two steps make a generated file available in the hill-climbing report that the claude-api skill builds for an eval of a Claude app. First, the file is saved to disk inside the directory of the variant (the version of the app tried in that round) that produced it, such as `v2/out/`. Second, the producing trace turn gets an attachment whose path starts at the flow root, so it includes the variant name. That path is the value of `ref`:

```json
"attachments":[{"kind":"html","ref":"v2/out/case_3.html"}]
```